Editing a settings file while Claude Code's Remote Control server is using it stops sessions from starting from that file. Two recoveries exist, depending on which settings are wanted. For the edited version, stop the server and start it again with the same command. For the settings the server began with, restore the file's earlier contents, then run the command again if it has exited. The terminal message for this case is `Session failed: Error: The settings file /path/to/settings.json has changed since Remote Control started, so this session did not start.`, and it concerns the file passed to `claude remote-control --settings`.